**Q: Automatic prompt caching is the recommended option on the Claude API, so when would anyone bother with the manual kind?**

Choose manual cache control when you need fine-grained control. Automatic caching takes a top-level `cache_control` argument and caches the last cacheable block in the request, so the position is picked for you. With manual control, you add `cache_control` to the specific content blocks that you want to mark. This Python SDK call marks the system prompt's text block and has no top-level setting:

```python
import anthropic

client = anthropic.Anthropic()
response = client.messages.create(
    model="claude-opus-5-6",
    max_tokens=16000,
    system=[{
        "type": "text",
        "text": "You are an expert on this large document...",
        "cache_control": {"type": "ephemeral"}
    }],
    messages=[{"role": "user", "content": "Summarize the key points"}]
)
```